**Q: We allowlist software by folder path and pin the approved version. Will that work for Claude Desktop under AppLocker or WDAC?**

Use a different rule type. When you enforce application control with AppLocker or App Control for Business, which was formerly called Windows Defender Application Control, allow Claude Desktop by publisher or by package family name rather than by path. Let the rule match any version as well, so that it keeps matching as the app updates. For the `.msix` package you deploy with Claude for Government, the publisher display name is Anthropic, PBC and the package family name is `Claude_pzs8sxrjxfjjc`.